**Replaced a bucket, verification failed. What bucket is the region on?**

The previous one. In Google-managed data controls, the beta Claude API settings for Claude on Google Cloud's Agent Platform, each region status of the `storage` control has an `effective_bucket` that identifies the bucket the region applies now. While a replacement bucket is `pending` or `failed`, it points to the earlier bucket, and it is `null` when the region applies none. The reference has two fields: `bucket_name`, the bucket's Cloud Storage name, and `project_number`, the number of the Google Cloud project that holds the bucket. `project_number` is written in decimal but returned as a string.